A missing log position means different things depending on when you see it. If an Access Transparency event that previously had a leaf index in the transparency log (beta) is later served without one, it breaks a verification rule. So does an unindexed event that newly turns up on the Activity Feed while your organization is enrolled. The unindexed events that are expected are those already served that way during your verifier's first run, and they are called your pre-log history.